For weeks, a travel agency's assistant answered questions from one booking-terms document, and each answer came with supporting quotes. Then a developer added a second document, the baggage rules, and the Claude API began returning an error. She searched for a single switch that would cover the whole request.

No such switch exists. Citations, the Claude API feature that returns quotes and their locations, are set on each document block, the block that carries a PDF or plain text. When some blocks have citations enabled and others don't, the API returns an error. Her new block lacked the field. The fix in Python is to add it to every document block:

```python
[
    {
        "type": "document",
        "source": {"type": "text", "media_type": "text/plain", "data": booking_terms},
        "title": "Booking terms",
        "citations": {"enabled": True},
    },
    {
        "type": "document",
        "source": {"type": "text", "media_type": "text/plain", "data": baggage_rules},
        "title": "Baggage rules",
        "citations": {"enabled": True},
    },
]
```